**The workload authorization grant and the two servers that accept it**

The workload authorization grant is the JSON Web Token that a self-hosted Claude Managed Agents deployment signs and presents to an OAuth authorization server. In return the deployment receives an access token, which it uses to call an MCP server. Two parties prepare for this exchange: the authorization server's administrator sets the server up to trust the deployment and check its grants, and the MCP server's owner sets that server up to publish metadata and check tokens.